**`AnthropicSelfHostedEnvironmentAccess` and self-hosted sandboxes**

`AnthropicSelfHostedEnvironmentAccess` is part of worker authentication for self-hosted sandboxes on Claude Platform on AWS: the worker uses IAM/SigV4 or an AWS-Console API key plus `AnthropicSelfHostedEnvironmentAccess`. Console environment keys do not work on that platform. Two more limits apply there: sessions on self-hosted environments cannot attach memory stores, and the `GET /v1/environments/{id}/work` list endpoint is unsupported, although other work endpoints function. Self-hosted sandboxes are in beta on the Claude API and Claude Platform on AWS only.